A climbing-gym chain's shared wiki says to put permitted websites in `allowed_hosts`. The note came from a Python developer, and a colleague working in C# can't find anything by that name in her SDK.

Both are dealing with the same setting in Claude Managed Agents (beta). An environment defines the agent's sandbox, and when it uses `limited` networking it has a list of allowed hosts. The spelling of that list depends on the Anthropic SDK:

| SDK | Name of the host list |
| --- | --- |
| General form, including Python | `allowed_hosts` |
| Java, PHP | `allowedHosts` |
| C#, Go | `AllowedHosts` |

The C# developer therefore needs `AllowedHosts`, with two capital letters. Whatever its spelling, the list also applies to web search and web fetch, although those tools run outside the sandbox. With no hosts listed, they return no search results or pages.